`id_token_signed_response_alg` is the setting that tells `openid-client` v5 and NextAuth.js v4 which ID token signing algorithm to accept. For ES256-signed ID tokens from Sign in with Claude (beta), set it to `ES256`. The location differs by library: `openid-client` v5 takes it in the client's metadata, and NextAuth.js v4 takes it in the provider's `client` option.